**What a fresh Claude Tag setup can already reach**

Before any admin configuration, Claude working in a Slack channel can already contact a documented set of package registries and developer hosts from its sandbox. An admin who wants less reach can pin an environment whose network access level is stricter, for example **No access**. The initial reach exists because every new Claude Tag environment starts at the level named **Limited access**.